A developer at a podcast network is wiring up a report that pulls Threads numbers programmatically, and the results come back blank. He cannot tell whether he lacks the right access or whether there is simply nothing to return.

The Threads Insights - Automations.app plugin in the Claude marketplace has a skill for this: `threads-api-readiness`. It prepares or troubleshoots authorized Threads API analytics access, and it separates permissions from empty or unavailable data. That distinction is exactly what he is missing, since a blank result could come from either side. The skill applies to authorized access, and it covers the preparation stage as well as the troubleshooting stage, so it fits both before a first setup and after something seems wrong. Automations.app makes the plugin, and he gets it through "Add to Claude" on its listing.